An on-call engineer for a pet adoption site's chat helper wants one alert for "Claude problems." Her draft lumps together cut-off answers, declined requests and failed calls, and the alert tells her little about what went wrong.

The Claude Messages API separates these into two kinds of outcome. A stop reason belongs to a successful response: the body contains a message, and its `stop_reason` field says why generation stopped normally, with values such as `end_turn`, `max_tokens` or `refusal`. Even a refusal from safety classifiers comes back as an ordinary HTTP 200. An error is a failed request: the HTTP status is 4xx or 5xx, processing did not succeed, and the response holds error details. Her monitoring should therefore track two things, the status codes of failed calls and the `stop_reason` values found in successful ones.